A university's network administrator, Tomás, is asked where a new sign-in service for Claude Code should be hosted. His campus is unusual: lab workstations and servers all sit on public IPv4 ranges.

For a Claude apps gateway, Tomás should settle the address before he picks the hosting. Claude Code refuses, at sign-in, a gateway whose hostname resolves to a public IP address, so the usual choice is a private address that users reach on the internal network or over a VPN.

His campus fits the second option. When an internal network uses public IPv4 ranges, the administrator can list one range that holds both the gateway and the users' machines. Claude Code takes that match as a sign that the gateway is on the internal network. If neither a private address nor a single shared range fits his network, Tomás should contact his Anthropic account team.